**Where async tools spend money, and how to contain it (Claude Messages API)**

Async tools let Claude keep working while a slow custom tool runs: the application first sends a `tool_result` with `status: "running"` and later sends more results for that call. Two sources of cost deserve attention when the tool is something like a paid cloud test run.

**Model round trips.** Partial output is delivered as a progress update, a late result that stays in the running state:

```json
{
  "type": "tool_result",
  "tool_use_id": "toolu_01",
  "content": "Job 12: 120 of 228 tests done so far. FAILED test_login",
  "status": "running"
}
```

Every such update is paid for with one request and one response from Claude. A suite of 228 tests that reported after each test would multiply that cost many times over. Buffer output as it arrives, and when the next request goes out, empty the buffer into one block for the call, with a line break between text outputs.

**What goes in each update.** An update is not a cumulative log. It names the job again, states that the job hasn't finished, and otherwise contains only lines that Claude hasn't received. Emptying the buffer at each send gives this behavior directly.

**Duplicate runs of the tool.** Rarely, Claude issues a second call to the same tool and makes no use of the late result. For a tool whose second run would cost money or alter something, build the handler so that a repeat does no harm. Look up the work first: if the job is in progress, hand back that job, and if it has finished, hand back the saved result. Start new work only when neither exists.